**Agent Skills and cross-product reuse**

Agent Skills allow cross-product reuse. A skill, meaning a folder with a `SKILL.md` file of metadata and instructions, is built once and can then be used across any skills-compatible agent. The condition is that the agent supports the format, and a large number of AI tools and agentic clients do support Agent Skills.